**Working backward from the key ID the data controls API needs**

When a platform saves its Enterprise Frontier Safeguards (EFS, beta) storage for Google Cloud with its own key, the data controls API expects a key ID for each region. That ID, prefixed `ekey_`, exists only after the key is registered with Anthropic. Registration comes after the EFS key service has been given access to the key, and the grant in turn needs a key and key ring already created in Cloud KMS. Read forward, this is the order for setting up a customer-managed encryption key (CMEK): create, grant, register, save.